`search-results-2025-06-09` was the beta header that enabled search result content blocks when Anthropic launched them in beta on July 3, 2025. The feature targeted RAG (retrieval-augmented generation) applications. Tools could return search results with proper source attribution, and Claude automatically cited those sources in its responses, at a citation quality matching web search. Custom knowledge base applications no longer needed document workarounds. The header requirement ended on the Claude API and Vertex AI on August 8, 2025.